# Architecture review notes: a content moderation backlog

A forum operator proposed sending its backlog of posts through Claude's Message Batches API, which handles large volumes of Messages requests asynchronously. The reviewers raised five points.

*Should the backlog go in as one batch?* The proposal now splits it into several, since very large datasets are easier to manage that way. The team will also dry run one request shape on the Messages API first to avoid validation errors.

*Can one bad request damage its neighbors?* No. The failure of one request does not affect processing of the rest. Requests in a batch are handled independently, with no data leakage between them.

*How will failures be noticed?* The job monitors processing status regularly. On retrieval it reads each request's `result` field, which reports `succeeded`, `errored`, `canceled` or `expired`. For `errored` results it records the extra error information supplied, and retry logic picks up the failed requests.

*The dashboard service runs in another Workspace. Can it fetch results?* It cannot. Batches and their results are isolated within the Workspace where they were created, reachable only by API requests in that Workspace or by users permitted to view Workspace batches in the Console. The retrieval step moves to the Workspace that submits the batches.

*Can moderators download results from the Console by hand?* That depends on a setting. Console downloads of batch results can be disabled for the whole organization or per workspace, so the team will check the setting at both levels before it relies on manual downloads.